**The `plugin` parameter of the `install-plugin` URL**

`plugin` is the required query parameter of the Claude Code VS Code extension's `install-plugin` URL. Its value is the plugin's name as the plugin's marketplace lists it, such as `code-review`. It determines which plugin's scope choice the plugins dialog shows when the link is opened. The other parameter, `marketplace`, is optional and defaults to `anthropics/claude-plugins-official`, so this link with only `plugin` is complete:

```text
vscode://anthropic.claude-code/install-plugin?plugin=code-review
```